Group members can get the attention of a bot run by the Telegram plugin for Claude Code in three ways when the group has `requireMention: true`. They can use a structured `@botusername` mention, reply to something the bot wrote, or send text that matches a regex the owner configured. The command below makes a message starting with "hey claude", or one containing the word "assistant", count as a trigger. The key that holds these regexes is `mentionPatterns`.

```
/telegram:access set mentionPatterns '["^hey claude\\b", "\\bassistant\\b"]'
```